Marguerite is preparing a short onboarding talk for new hires at her firm, and she wants to tell them what kinds of Meridian records they can look up from Claude. A raw list of tool names seems hard to remember, so she looks for a way to group them.

The Meridian AI plugin in the Claude marketplace lists 13 tools, and they split into two groups by name. Ten begin with `search_` and cover companies, deals, documents, document content, emails, interactions, meetings, notes, people and reports. Examples are `search_emails`, `search_meetings` and `search_people`. The other three are not search tools: `get_report_data`, `list_filter_attributes` and `whoami`.

Her outline therefore has one part for the ten searchable subjects and another for the three exceptions. She points out that reports appear in both parts, through `search_reports` and `get_report_data`.